**Our primary owner is creating an admin key for my script and asked which scopes to select. The script shows Claude Enterprise spend limit requests and lets a manager approve them. Does the read scope cover that?**

It covers only the display half. In the Spend Limits API, an Enterprise Admin API key with `read:spend_limits` can retrieve a spend limit, list increase requests and retrieve a single request. Changes need `write:spend_limits`: setting a per-user override, deleting one, and approving or denying an increase request. The split follows the HTTP method, with `GET` on the read side and `POST` and `DELETE` on the write side.

Ask for both scopes. The primary owner selects them while creating the key in claude.ai. Claude Platform (Claude Console) organizations can't use this API.